**tres-tx-story: color coding**

The tres-tx-story skill in the TRES Finance plugin for Claude Code assigns fixed colors to the parts of its transaction flow diagram. Arrows and their label text share a color by type: outflows are red `#dc2626`, inflows are green `#16a34a` and gas is orange `#ea580c`. Each node has a fill and a stroke. The sending internal wallet uses fill `#EAF3DE` with stroke `#639922`, the receiving internal wallet uses `#dcfce7` with `#16a34a`, and the smart contract uses `#EEEDFE` with `#7F77DD`.